**An edit that your code never made**

Code can leave `system` and earlier messages untouched and still fail the prefix check on Claude Fable 5.2, getting a 400 error when it resends thinking blocks. It is enough for a server's tool list to change from one request to the next. A test on Claude Opus 5.5 or Claude Fable 5.1 misses this, as their blocks don't treat the change as an edit. A second test run on `claude-fable-5-2` is thus needed wherever tool lists are unpinned in the MCP connector.